A support engineer has a ticket that says only "error 4733 when connecting Zoom", and she wonders whether the Zoom plugin for Claude (in anthropics/knowledge-work-plugins) has a reference tied to wording like that. It does: the `zoom-oauth` skill declares trigger phrases in its header, and three of them are error numbers. Part of the list reads:

```yaml
triggers:
  - zoom oauth
  - zoom authentication
  - server to server oauth
  - s2s oauth
  - zoom access token
  - zoom refresh token
  - authorization code flow
  - device authorization
  - pkce
  - oauth error 4709
  - oauth error 4733
  - oauth error 4735
  - redirect uri mismatch
```

Her ticket corresponds to `oauth error 4733`. The other phrases name topics (tokens, flows, PKCE) or a symptom, the redirect URI mismatch. All of them belong to `zoom-oauth` because it is the plugin's reference skill for Zoom authentication, including the debugging of OAuth failures.